`mode` set to `ro` marks an `allowedWorkspaceFolders` entry as read-only in Claude Desktop on third-party (3P); the default is `rw`. In a task in the Claude tab, the agent can view and search a read-only folder but cannot modify it. The protection is narrower in Code sessions other than SSH remote sessions. There, read-only applies to Claude's file tools only and isn't enforced for shell commands.

```json
{"path": "/Volumes/Shared/Reference", "mode": "ro"}
```